**Q: Which Claude model does the rule engine use in the Cookbook's content moderation pipeline?**

None. The rule engine in the Claude Cookbook guide "Content policy enforcement with Claude" makes no model calls. It takes the compiled rules, which Claude produced earlier from the written policy, and applies them to the typed fields that Claude extracted from the content. Given the same inputs, the engine always returns the same verdict. It also produces an audit trail for each assertion, an assertion being a single check inside a rule. Claude's work is finished before the engine starts, in the compiler and extractor stages. The Python notebook imports the engine's functions with `from engine import evaluate, validate_document`.